Creating a candidate, considering a candidate for a job, changing an application's stage and adding a note to a candidate each have a matching tool that Claude can use: `create_candidate`, `consider_candidate_for_job`, `change_application_stage` and `add_note_to_candidate`. Together they make up the four action tools of the Ashby plugin for Claude.